A fleet-maintenance planner for delivery vans stalls midway with a `stop_reason` of `budget_reached`. The developer tries raising the limit generously, but the update is rejected. It turns out that the session's usage now includes a model that has no list price.

Session budgets in Claude Managed Agents (beta) work by pricing everything a session consumes at public list rates. Once unpriced usage enters the total, the budget can't measure the session's spend any longer. The session can then pause at `budget_reached`, and attempts to change the budget are rejected.

Removing the budget is how this session resumes. In Python:

```python
unbudgeted_session = client.beta.sessions.update(session.id, budget=None)
print(unbudgeted_session.budget)  # None
```

The paused work continues automatically after the update is accepted. Removal is one-way, though: this session can never be given a new budget, so the rest of the planning job runs without a cap.